**Generating Bedrock tokens for a two-region Claude deployment**

*We're going to call Claude in Amazon Bedrock from two AWS regions, using software that can't sign requests. How are the tokens created, and does region matter?*

Region matters for short-term bearer tokens (AWS calls bearer tokens Amazon Bedrock API keys): one works only in the AWS region where you generate it. For two regions, generate a short-term token in each.

You have two ways to create a short-term token: the Amazon Bedrock console, or one of AWS's token generator libraries. Long-term tokens can be generated in the Amazon Bedrock console too, though AWS recommends that type only for exploration. The API keys page of the Amazon Bedrock User Guide has the instructions for generating them.